**Q: If I turn on incognito chats in Claude Desktop, nothing from those chats goes anywhere, right?**

That's not quite so: your model provider still got what users sent. Claude Desktop v20.10192.0 (2026-12-29) added `incognitoChatsEnabled` for third-party (3P) deployments, off by default. When it was `true`, users could start chats that stayed out of four places: their history, memory, search, and your organization's telemetry.

The chats also existed on the user's computer for a while. Claude deleted them there when it quit. After a crash, the deletion happened when Claude next started, so they remained until that next launch.